**How does a federation rule point at its issuer and service account? By name?**

*I tried putting `azure-prod-tenant` in my rule for an AKS workload.*

Use IDs, each of which has its own prefix. In an Anthropic federation rule, `issuer_id` takes the federation issuer's `fdis_...` ID, `target.service_account_id` takes the service account's `svac_...` ID, and `workspace_id` takes a `wrkspc_...` ID. Set `target.type` to `"service_account"`. These fields from the documented example rule show the layout, with `match` and `token_lifetime_seconds` omitted:

```json
{
  "name": "azure-inference-worker",
  "issuer_id": "fdis_...",
  "target": {
    "type": "service_account",
    "service_account_id": "svac_..."
  },
  "workspace_id": "wrkspc_...",
  "oauth_scope": "workspace:developer"
}
```

That example sets `oauth_scope` to `workspace:developer`.